**A colleague told me the only way to block attachments in Claude for Office is by the label on the document that's open, and the attached file's label is ignored. True?**

No. In the add-in's `access_policies` statements, the `file.upload` action decides whether a file may be attached as an upload, and it can key off the attached file's own Microsoft Purview sensitivity label. This works for Office files and PDFs. To refuse uploads carrying a given label, write a `deny` on `file.upload` with a resource of type `uploaded_file` and match the label's GUID:

```json
{
  "effect": "deny",
  "action": "file.upload",
  "resource": {
    "type": "uploaded_file",
    "identifiers": [{ "type": "mip_label_guid", "equals": "<guid>" }],
    "description": "Confidential - Restricted"
  }
}
```

Replace `<guid>` with the GUID of the label from your tenant.